An operations specialist at a publishing house is documenting how an automated browser edits text in a web editor. Some steps press several keys together, such as a modifier with a letter, and others press keys one after another. She needs to write down how the two cases are told apart.

In the beta Messages reference of the Claude API, the browser toolset's `key` action, with input type `BetaBrowserKeyInput`, presses a key or a key chord. Two separators carry different meanings. A "+" combines modifiers with a key, as in "ctrl+a" or "cmd+shift+p". A space sequences presses, as in "Backspace Backspace Delete", which is three presses in order.

Her rule for the documentation follows directly: join modifiers to their key with "+" to form a chord, and separate successive presses with a space.